Customization frameworks are an Intermediate Safeguard that Anthropic suggests developers create for a Claude API deployment. Such a framework narrows what end users can do in one of two ways. It can restrict their interactions with Claude to a limited set of prompts, or it can allow Claude to review only a specific knowledge corpus that the developer already has. Either restriction decreases users' ability to engage in violative behavior.